One chart for every 200-300 words is the spacing set for the final report in Task 5, Report Assembly, of the initiating-coverage skill. The interval follows from the skill's own description of good equity research: dense text accompanied by many illustrating images, with 60-80% of the page covered and at least one chart on each page. This skill for writing initiation reports is part of the equity-research plugin in the anthropics/financial-services repository.